# Review comments on a shared Claude Code settings change

A pull request proposes adding these keys to the repository's Claude Code project settings, `.claude/settings.json`:

- `prUrlTemplate`
- `sandbox.autoAllowBashIfSandboxed` and `sandbox.allowUnsandboxedCommands`
- `sandbox.enableWeakerNestedSandbox` and `sandbox.bwrapPath`
- `sandbox.credentials.preset` and `sandbox.credentials.allowPlaintextInject`
- `requiredMinimumVersion` and `requiredMaximumVersion`

**`prUrlTemplate`: approved.** We want PR links to open our internal code-review tool instead of github.com, and this key is valid in any settings file.

**The two command keys: approved for scope.** The sandbox isolates Bash commands from the filesystem and network. `sandbox.autoAllowBashIfSandboxed` skips the permission prompt for commands running inside it, and `sandbox.allowUnsandboxedCommands` either permits or forbids Claude retrying a blocked command outside it. Any settings file can hold both. Please say in the description which retry behavior you intend.

**Container support: half approved.** `sandbox.enableWeakerNestedSandbox` runs the Linux sandbox inside an unprivileged container and may stay here. `sandbox.bwrapPath`, which locates a bubblewrap binary that is not on `PATH`, is managed-only, so ask the administrators who deploy our managed settings.

**Credential keys: remove.** `sandbox.credentials.preset` controls whether locations like `~/.ssh` and `~/.aws` are hidden from sandboxed commands. `sandbox.credentials.allowPlaintextInject` lets masked credentials go to plain HTTP services on trusted test networks. Neither belongs in a project file, because both are restricted to user settings (`~/.claude/settings.json`) or managed settings.

**Version keys: remove.** These make Claude Code refuse to start when its version is too old (`requiredMinimumVersion`) or too new (`requiredMaximumVersion`) for the organization, and only managed settings can set them. The similarly named `minimumVersion` is allowed in any file, but it does a different job: it keeps auto-updates from installing anything below a version.